**How strict is the match for Claude's prompt caching? Is "nearly identical" good enough?**

No. Prompt caching on the Claude API cuts latency and cost only when the beginning of your prompt is byte-for-byte identical to a recent request. A near match doesn't earn the savings.

The awkward part is how little you learn when the match breaks. Without cache diagnostics, the only signal is `usage.cache_read_input_tokens` dropping to zero, and that number gives no indication of what changed. Cache diagnostics is the feature that fills the gap: include a `diagnostics` object on your requests, pass the `id` of the previous response as `previous_message_id`, and the API compares the two requests and reports where they diverged.